**Q: Geordie AI already covers Claude Code and Cowork for us. What would its Compliance API connection add?**

Breadth. Geordie AI, an agentic security and governance platform, uses the Claude Compliance API to extend its existing coverage of the Claude suite, including Claude Code and Claude Cowork, across the full Claude Enterprise deployment surface. Combined, these give security and compliance teams a single, coherent view of every Claude use case and activity across the enterprise, with the visibility and controls to govern it.

The Compliance API is the interface through which security platforms access Claude conversation content, session content, and activity events for Claude Enterprise. Only the Primary Owner can enable it. Once an access key exists, the Geordie AI setup guide covers the connection.